# How to recover an MCP tool that Claude Code leaves out because of its name

An MCP (Model Context Protocol) server can connect and work in Claude Code while one of its tools is never offered to Claude. One cause is name length. A tool's full name has a form such as `mcp__<server>__<tool>`, and the API accepts at most 128 characters for it. Claude Code omits any tool over that limit and keeps sending the server's remaining tools.

**Step 1: Confirm the cause.** Start a session with debugging from your shell:

```bash
claude --debug
```

Open `~/.claude/debug/<session-id>.txt` and look for this line:

```text
Tool "mcp__<server>__<tool>" is not sent to Claude: its name has <N> characters and the API accepts at most 128
```

**Step 2: Shorten the part you control.**

- As the server's maintainer, give the tool a shorter name.
- For a server defined in your MCP configuration, rename the server there, for example `db` in place of `analytics-database`.
- For a server bundled in a plugin, the full tool name also contains the plugin name. Ask the plugin's maintainer to shorten the server or tool name.

**Step 3: Update references.** After renaming a server in your configuration, change everything that refers to the server or its tools by the old name, such as permission rules and hook matchers.

Versions before v2.1.292 behaved differently. They sent the tool despite its length, and the API rejected every request that included it with `API Error: 400 ... tools.N.custom.name: String should have at most 128 characters`.